**Three places where Claude Code 2.1.283 changed git and repository handling**

The Claude Code 2.1.283 release touched repositories in plugin evaluation, in the self-hosted runner and in cloud sessions. The changes differ in kind.

| Where | What changed |
|---|---|
| `claude plugin eval` | Git 2.31 or later is required when git is installed. |
| Self-hosted runner | Git in lifecycle hooks leaves out certain hooks and does not sign commits by default. |
| Cloud sessions | A private repository with read-only access can be attached. |

For `claude plugin eval`, the change is a version check. A machine with an older git has its run refused with a message naming the version, and the requirement applies only when git is installed.

For the self-hosted runner, the change makes git do less. In lifecycle hooks, git skips a repository's Git LFS `pre-push` hook, ignores a system `core.hooksPath` that is writable, and does not sign commits without `--configure-git`. Separately, under Anthropic-managed git, the runner's own git always verifies Anthropic's git route.

For cloud sessions, the change allows more. When a user adds a private repository to a running session, and the user's GitHub account can read that repository but cannot push to it, the repository now attaches for reading.

Cloud sessions also changed in a way unrelated to git. New routine schedules default to a few minutes past the hour, and a note explains that routines set exactly on the hour can start several minutes late.